**Troubleshooting: `400` errors with a parent organization's key in usage and cost reports**

Claude Platform's Usage and Cost Analytics API offers reports by project and project tag in beta, under the header `analytics-usage-cost-2026-08-24`. A parent organization's key reports across its child organizations, and it has extra restrictions in these reports. Check the following causes when such a request fails.

*The request groups or filters by project tag.* Every organization keeps its own tags, so a parent key gets a `400` error for either operation. Send the request once per child organization, with that child's Analytics API key. Chat and session tags, which use `claude_apps` in the request, are under the same restriction.

*One of the organizations lacks access to project tags.* Grouping by `claude_project_id` and filtering by `claude_project_ids` (`claude_project_ids[]` in cURL) succeed only when all organizations that the request reads have that access. If any one doesn't, the response is a `400` error. To exclude it, name the remaining organizations in `organization_ids`. The spelling is `organization_ids[]` in cURL, `organizationIds` in Java, `organizationIDs` in PHP, `OrganizationIds` in C#, and `OrganizationIDs` in Go.

*The grouping by project is too detailed or too long.* A parent key that groups by `claude_project_id` is held to the first row of the grouping limits table. That row allows no other dimensions in `group_by[]`, a `time_bucket_width` of `1d` or none at all, and a range of at most 31 days. Adding `model`, or asking for `1h` buckets, breaks the limit. For this purpose, `cost_type` and `token_type` aren't counted as other dimensions.